Every evening Hana, a game developer on Windows, starts a Claude Code background session and closes her terminal, and the service behind it stops too. Her workaround is to leave a terminal window minimized overnight.

The symptom points to how the background service, the process that hosts background sessions, was started. On Windows, Claude Code launches it through PowerShell so that it survives closing the terminal, choosing PowerShell 7 when it's installed and Windows PowerShell 5.1 otherwise. When neither PowerShell can run, Claude Code starts the service directly. A service that stops along with the terminal was started that way, without PowerShell.

Hana has two fixes. She can install PowerShell 7, or she can ask her administrator to unblock PowerShell. Either one lets the background service outlive the terminal.